**I'm building an internal status page and want it to use the same labels our admins see in the Claude Console. How do the bucket statuses in the API translate?**

The Admin API describes each Enterprise Frontier Safeguards (EFS, in beta) customer-owned bucket with an External Storage, which is Anthropic's record of the bucket. Its `status.type` has four values, each with a label under **Storage destinations** in the Claude Console:

| `status.type` | Console label |
| --- | --- |
| `pending_configuration` | Needs setup |
| `available` | Ready |
| `active` | Active |
| `draining` | Draining |

The first two are easy to confuse. `pending_configuration` is a bucket that has been registered and not yet activated. `available` is one that has been activated but that no workspace uses.